**Same tokenizer, different totals**

Customers of a form-filling service are charged from a per-request token estimate that was calibrated on Claude Haiku 5.5. The founder hears that Claude Sonnet 5.6 splits text into tokens the same way and concludes that the estimate needs no recheck.

The first half is right: Claude Sonnet 5.6 has the same tokenizer as Claude Haiku 5.5, Claude Sonnet 5.5 and Claude Sonnet 5. The conclusion doesn't follow. The API can add a different number of tokens for a system prompt and for tools, so a request's total can shift even though its text is unchanged.

Counting loose text won't reveal this. The founder should take a few complete Messages API requests, with the real system prompt and tool definitions included, send them to both models, and compare the token usage. The check belongs in a migration from any starting model.